Tom owns a bike repair shop and has never studied how to work with AI. He found two Anthropic courses with similar names and cannot tell which to open first. He would like to understand the basics properly before applying them to his shop.

The recommended order is to complete "AI Fluency: Framework & Foundations" first and then begin the Claude Academy course "AI Fluency for small businesses." The reason is depth. The small business course touches the foundational AI Fluency concepts only lightly, so participants who want a deeper understanding should finish the foundations course before starting it. If Tom jumped straight to the small business curriculum, he would still meet the 4D Framework (Delegation, Description, Discernment, and Diligence), but in a lighter treatment than the foundations course provides.